**Sticky routing and message threads**

Sticky routing is a behavior of server-side fallback on the Claude API. It begins after a request falls back, where that request is either a message thread create request or a request without `thread`. For about an hour afterward, later create requests for the same conversation that include `fallbacks` might be sent directly to the fallback model, with no attempt on the model you requested. Message threads (beta) store none of those turns, and every one that is answered restarts the hour.